`egress.mode` and `image.pullPolicy` both bear on whether Kubernetes sandboxes start after self-hosted Claude Managed Agents is upgraded from 0.16.0 or earlier. When `egress.mode` is `closed` or `gateway`, sandboxes don't start if they can reach the internet over IPv6 or reach node-level DNS such as NodeLocal DNSCache. Run the startup checks yourself and close any open route. When images are preloaded on nodes, `image.pullPolicy` has to be `IfNotPresent` in every sandbox values file.